**Pull request: trial delete auditing on our self-hosted workers**

**Summary.** Our Claude Managed Agents (beta) sandboxes sync memory stores through `EnvironmentWorker`. We want to see which files the workers would remove from a store before trusting the `"enabled"` delete mode. This change sets delete propagation to `"log_only"`, which performs the same checks as `"enabled"` but only logs the would-be deletions. It also sets the sync interval to 10 seconds.

**TypeScript per-session entrypoint.** The existing signal wiring stays: `process.once` handlers for SIGTERM and SIGINT call `controller.abort()`.

```typescript
const controller = new AbortController();
process.once("SIGINT", () => controller.abort());
process.once("SIGTERM", () => controller.abort());
await new EnvironmentWorker({
  client, workdir: "/workspace", signal: controller.signal,
  memorySyncIntervalMs: 10_000, memorySyncDeletions: "log_only",
}).handleItem();
```

A worker constructed with explicit identifiers takes the same two fields: `new EnvironmentWorker({ client, environmentId, environmentKey, workdir: "/workspace", memorySyncIntervalMs: 10_000, memorySyncDeletions: "log_only" })`.

**Go per-session entrypoint.** Cancellation still arrives through the context from `signal.NotifyContext`, which is handed to `HandleItem`.

```go
ctx, stop := signal.NotifyContext(ctx, os.Interrupt, syscall.SIGTERM)
defer stop()
opts := environments.EnvironmentWorkerOptions{
	Workdir:             "/workspace",
	MemorySyncInterval:  10 * time.Second,
	MemorySyncDeletions: environments.MemorySyncDeletionsLogOnly,
}
environments.NewEnvironmentWorker(client, opts).HandleItem(ctx, environments.HandleItemOptions{})
```

**Python worker.**

```python
EnvironmentWorker(client, environment_id=..., environment_key=..., workdir="/workspace",
                  memory_sync_interval=10, memory_sync_deletions="log_only")
```

**Notes for reviewers.** Please check the units: TypeScript counts milliseconds, Python counts seconds and Go uses a duration. While the trial runs, a file that an agent removes locally stays in the store and shows up in the worker log. The follow-up is to read those log lines and, if they match what we expect, move to `"enabled"`.